**Q: I assumed Anthropic's human-resources plugin only handles things like offer letters and onboarding checklists, with nothing for working out how many people a team needs. Am I right?**

No, the plugin covers that too. The human-resources plugin in the anthropics/knowledge-work-plugins repository includes a skill named `org-planning`, which handles headcount planning, org design and team structure optimization. In this plugin, a skill is domain knowledge that Claude uses automatically when it is relevant, as opposed to a slash command such as `/draft-offer` or `/onboarding` that you invoke explicitly. The skill is defined in the file `human-resources/skills/org-planning/SKILL.md`, and its stated purpose is to "Help plan organizational structure, headcount, and team design."